What an organization needs determines how it should add users to Claude Enterprise. For a small, controlled pilot, admin-managed invitations sent through the Admin Console, known as manual provisioning, fit best. If simple setup matters and less control over access is acceptable, accounts can be created when users first log in with single sign-on, which is Just-in-Time (JIT) provisioning. To keep users synced automatically from an identity provider, the organization uses System for Cross-domain Identity Management (SCIM), the method recommended of the three.